A news-summarizing startup creates a workspace for each new edition, and the developer is tired of editing the encryption key's rules every time. She would like all workspaces in the AWS account to be allowed.

With customer-managed encryption keys (CMEK) on Claude Platform on AWS, the key policy's conditions determine which workspaces can use the key. To allow every workspace in the account, she deletes the `StringEquals` entry and keeps the `ArnLike` entry on `aws:SourceArn`.

The sample policy takes the narrower route. It limits encryption and decryption to listed workspaces through this entry, which holds each workspace's compartment ID:

```json
"StringEquals": {
  "kms:EncryptionContext:anthropic:compartment_uuid": ["<COMPARTMENT_UUID>"]
}
```

If she later wants only certain editions to encrypt and decrypt with the key, she restores the entry and lists one compartment ID per workspace.